**`UserMessage` and `AssistantMessage` as lists**

`UserMessage` and `AssistantMessage`, the keys for your messages and for Claude's reply text in a Claude Code mod's `style` object, can each hold a list of up to four objects. Every message gets one of the objects, in no set order, and keeps it. This JavaScript defines two bubbles:

```javascript
const style = {
  UserMessage: [
    { backgroundColor: '#1d5fd1', color: '#ffffff' },
    { backgroundColor: '#e9e9ec', color: '#1c1c1f' },
  ],
}
```

Pass it to `$.theme.set` to see the variation in the Desktop app's Code tab (Claude Code v2.1.329 or later).